**If `/claude-api hillclimb` runs unattended with no chat window, how does anyone check progress later?**

They open `narrative.md`. After every round, the status table (one row per round with scores, performance and cost) is written at the top of that file, so the per-round record exists on disk even for a headless run. Below the table sits a short paragraph on which variant of the Claude-powered app is winning and why.

There are two ways to read it. The full report viewer renders the file in its NARRATIVE panel, and without the full viewer you open the file directly. Either view lets a user or a resumed session see the state of play in one screen, provided the file is kept current each round.